**Giving a Workers MCP server its upstream API key**

An MCP (Model Context Protocol) server on Cloudflare Workers that calls an upstream API gets its key as a secret. In the approach given by the `build-mcp-server` skill of Anthropic's mcp-server-dev plugin, code inside the server class's `init()` method reads the key like this:

```typescript
env.UPSTREAM_API_KEY
```

The secret has to be stored first, and the command for that step is `npx wrangler secret put UPSTREAM_API_KEY`.